To see only the files tied to one session, a caller of the Claude API's beta Files API narrows the file list by scope. A scope is the context in which a file was created, and a session is one example. Supplying the ID of that scope leaves every file that isn't associated with it out of the results. On `GET /v1/files` (List Files), the optional query parameter that takes this ID is named `scope_id`.